`change.md` explains what changed and why in a non-baseline variant directory (`v1`, `v2` and so on) of an eval built with `/claude-api build-eval` for a Claude app. The report builder takes its first non-heading line as the variant's one-line description. When the file is missing, the report's Harness Changes panel, which presents the edits made for a variant, has no rationale: the user sees that a metric moved but not what caused it.